**Test plan for a Messages API loop with async tools**

Use these cases to check a Python loop against the behavior of Anthropic's example loop for async tools on the Claude Messages API. The fixtures are a slow `run_tests` tool, a quick tool, and the declared `wait` tool. A running result is a `tool_result` with `status: "running"`, and a late result is one sent afterward for the same call. Because Claude may wait by calling `wait` or by ending its turn, the plan exercises both.

1. **Slow call.** Feed a response that calls `run_tests`. Expect the tests to start and a running result to go out immediately.
2. **Quick call during the run.** Expect an immediate final result. Repeat with the tests already finished, and expect their late result in that same message.
3. **Lone `wait`, tests running.** Expect no answer until a running call finishes or the time limit passes, then a single message with the wait answer and the late results.
4. **Lone `wait`, nothing running.** Expect an immediate answer.
5. **`end_turn`, tests running.** The loop must not exit. Expect it to wait up to 30 minutes and send the late results once a call finishes.
6. **`end_turn`, nothing finishes in 30 minutes.** Expect the loop to end.
7. **`end_turn`, nothing running.** Expect the loop to end.
8. **Another stop reason, such as `max_tokens`.** Expect the loop to end and the response to be absent from `messages`.

The 30 minutes are the example's own limit. The API measures no timeout, so choose a limit longer than your slowest tool takes.